Deciding whether a Claude API call is beta settles three names in C# code: the method, the imported namespace and the class for a user message. A regular call with the Anthropic C# SDK imports `Anthropic.Models.Messages`, builds a `UserMessageParam` and sends it with `client.Messages.Create`. A call that needs a beta feature keeps the overall shape, lists its flag in `Betas`, and switches to the beta names shown here:

```csharp
using Anthropic;
using Anthropic.Models.Beta.Messages;

AnthropicClient client = new();

var response = await client.Beta.Messages.Create(new MessageCreateParams
{
    Model = "claude-opus-5-6",
    MaxTokens = 4096,
    Betas = ["<beta-flag>"],
    Messages = [ new BetaUserMessageParam { Content = "..." } ],
});
```